**Test plan: edge cases for a Python reader of Claude Tag rule events**

A script that labels Claude Tag proxy rule events from the Activity Feed can pass on ordinary input and still mislead on unusual input. Such events, `ccr_agent_proxy_rule_created` and `ccr_agent_proxy_rule_updated`, describe domain entries changed in claude.ai or through the Claude Tag API (beta, Claude Enterprise only), while the Compliance API is on. The function under test receives the event's fields as a dictionary.

```python
KINDS = {
    "allow": "allow entry",
    "deny": "block entry",
    "require_approval": "entry that requires approval",
}

def label(fields, details_omitted):
    if details_omitted:
        return {"details": "unavailable"}
    return {
        "kind": KINDS[fields["action"]],
        "ports": fields.get("ports") or "all",
        "methods": fields.get("methods") or "all",
        "hosts_complete": not fields.get("hosts_truncated"),
        "ports_complete": not fields.get("ports_truncated"),
    }
```

**Case 1: every action.** Run the function with `allow`, `deny` and `require_approval`, the three values that `action` takes. A two-way branch would mislabel one of them.

**Case 2: blocking.** Confirm that the lookup key is `deny`. The entry is called a block entry, but the event's value is `deny`, so a filter for the word "block" finds nothing.

**Case 3: empty lists.** With `ports` and `methods` empty, expect "all" for both, because an empty field means that the entry matches all of them.

**Case 4: omitted details.** Set `details_omitted` for an organization that uses a customer-managed encryption key or couldn't be checked for one. There, fields such as `hosts` and `methods` are empty whatever the change was, so printing "all" would be unfounded.

**Case 5: cut lists.** Set `hosts_truncated`, then `ports_truncated`, to `true`. Each signals that a long list was shortened, so the output must mark that list as incomplete instead of implying that an absent host or port was removed.